An uncaught exception in a Java tool function reaches Claude as a tool result carrying `is_error: true`, with no step in between where application code could review it. To choose what Claude reads instead, wrap the function body in a try/catch and return text you wrote, such as a note that a lookup failed. This is how error handling works in the tool runner of the Claude API's Java SDK, the beta helper that automates tool calls, which currently has no support for intercepting tool errors.